To get from an incoming Zoom event to an outgoing Zoom API call, a Rivet-based Node.js backend puts its business logic between two Rivet components. On the inbound side is `webEventConsumer`, and on the outbound side is `endpoints.*`, which leads to the Zoom APIs. The full order is:

```text
Zoom Events -> Rivet webEventConsumer -> business logic -> Rivet endpoints.* -> Zoom APIs
```

This is the architecture given in the Rivet Event-Driven API Orchestrator guide, a use case in the Zoom plugin for Claude in the anthropics/knowledge-work-plugins repository.